**Require Trusted Devices**

Require Trusted Devices is a setting in Organization settings that applies to the new unified Claude experience (Chat and Cowork unified), the merged chat and Cowork experience on Enterprise plans. It requires members to verify each new device before that device can connect remotely to Claude on their computer.